The verdict on a job, build or request has to follow from a breakdown of its time window. That breakdown is a single bar split into time buckets totalling about 100%, each segment showing its percentage and unaccounted time visible. Buckets at 0% are not drawn but named in the caption, which lists the share of every bucket. Fan-out child jobs and other parallel work get their own bar below and are never summed into the main bar. Anthropic's claude-tag-oncall plugin makes this figure, "where the time went", the final chart of its time chart.